**How much does the session need to say about its agent?**

The answer picks the argument shape in Ruby. When identifying the agent is enough, `agent: agent.id` does it. When the version should be stated too, the typed hash `agent: {type: "agent", id: agent.id, version: agent.version}` carries both values. When this one session needs a different `model`, `system_` or `tools`, the `agent_with_overrides` form applies the change to that session and no other. All three are forms of the `agent` parameter of `client.beta.sessions.create` in Claude Managed Agents, and each requires an agent that already exists.